**I put `"parentSettingsBehavior": "merge"` in the Claude Code registry policy on our PCs, but Claude Desktop's policy still isn't applied in Code. We use the Claude API. Why?**

Find out whether the organization that owns your credential has server-managed settings. With the Claude API as the inference provider, Code sessions in Claude Desktop on third-party (3P) ask Anthropic for those settings. While they apply, Claude Code by default ignores most keys in its file, OS profile, or `HKLM` registry policy on the device, and a `"merge"` placed in any of those has no effect. To keep Claude Desktop's policy values, set the key inside the server-managed settings themselves:

```json
{
  "parentSettingsBehavior": "merge"
}
```